# Decision guide: `/background` or `/fork` in Claude Code

Claude Code offers two commands for taking work from the interactive session you are in to a background session, a full conversation that keeps running without a terminal attached. Background sessions appear as rows in agent view (`claude agents`), which is in research preview.

| You want to | Use | Result |
| :- | :- | :- |
| Get your terminal back while the work continues | `/background` or `/bg` | The conversation itself moves |
| Stay where you are and start parallel work from the same context | `/fork` | A copy goes, and the original keeps running |

**Choose `/background` when one conversation is enough.** You can hand over one more instruction on the way out:

```text
/bg run the test suite and fix any failures
```

A response that is in progress carries on in the background session. The exception is an active `/ship` or `/steward` watch: `/bg` then keeps the session in the foreground and prints why.

**Choose `/fork` when the work splits in two.** The copy gets its own row and begins with the full conversation so far. It inherits the model, permission mode and effort level, along with any directories or "don't ask again" permission grants you added during the session.

Be aware that the two conversations are separate from that moment. The copy's results don't flow into the original by themselves. Where cross-session messaging is enabled, Claude in either session can explicitly message the other.

**Check one condition first.** With agent view turned off, `/fork` doesn't copy the session. It starts a forked subagent.